**Creating an Admin API key for Claude Enterprise**

An Admin API key for the Claude Enterprise Admin API (public beta, Enterprise plans with usage credits enabled) can be created only by the Primary Owner of the Claude Enterprise parent organization. The steps are:

1. Sign in as the Primary Owner.
2. Go to Organization settings > API and find the Keys section.
3. Create the key, name it and select its scopes. Scopes from different APIs can share a key, for example `read:analytics` and `read:spend_limits`.
4. Copy the secret, which starts with `sk-ant-api01-`, into a secrets manager. The full secret is displayed only once.